A news publisher has several machine apps in Okta, and the developer wants to pick out the headline-testing job as the one that gets Claude API access. She needs to know which value in the token identifies that app.

Workload Identity Federation (WIF) handles this with a federation rule, which matches on claims in the incoming JWT. For an Okta service app using the `client_credentials` grant, Okta sets the access token's `sub` claim to the application's Client ID and the `iss` claim to the authorization server's issuer URL.

The rule therefore matches on `sub`, with the job's Client ID placed in `match.subject_prefix`:

```json
{
  "match": {
    "subject_prefix": "0oa1b2c3d4e5f6g7h8i9",
    "audience": "https://api.anthropic.com"
  }
}
```

This fragment is the `match` part of the full rule. She replaces `0oa1b2c3d4e5f6g7h8i9` with the Client ID that Okta generated for the headline-testing app.